When a user wants to open, show, or view a PDF and work on it visually together with Claude, the PDF Viewer plugin has a skill meant for that situation. The work might be to annotate, highlight, stamp, fill form fields, place a signature or initials, or review markup. According to its description, the skill to use in those cases is the interactive PDF viewer named `view-pdf`.